`--fork-session` is one of two ways to continue without the worktree when a non-interactive Claude Code resume (`claude -p` or the Agent SDK) fails with `cannot resume into worktree` while transcript writes are suppressed. The other is starting a new conversation. Claude Code normally clears the session's binding to its git worktree, or isolated checkout, after this error. With transcript writes suppressed the clear can't be saved, so the error says the same command will be refused again.